**I'm writing a parser for `/v1/organizations/analytics/user_usage_report`. Does it return a bare array, or is there a wrapper?**

There's a wrapper. A 200 response from this legacy Claude Enterprise endpoint (Get Per-User Token Usage) is a JSON object with five top-level fields:

- `data`: the array of usage rows for the page.
- `data_refreshed_at`: the RFC 3339 timestamp of the export that served the response. It is null when no export covers the range yet, and `data` is then empty.
- `has_more`: a boolean telling you whether another page exists.
- `next_page`: the cursor for that page, or null.
- `organization_id`: for example `org_013FP9SaFPBg7Kw7fetjn6cF`.

Data beyond `data_refreshed_at` is incomplete, so set `ending_at` to that value or earlier for stable results.